**Where a Claude Code mod keeps data shared across sessions**

Data that more than one Claude Code session modifies shouldn't live in a file that the mod rewrites. The mods API's file write, `$.fs.write`, overwrites content in place with no atomic swap, so another process reading at that moment can see half-written content. The mods API location meant for data that several sessions change is `$.store`.